A travel-itinerary generator used to begin every reply for the model by appending a half-written assistant line to the conversation. After the team switched to Claude Opus 5.6, those requests started returning 400 errors.

That half-written line is a prefill, an `assistant` message in the last position of `messages`. Only Claude 4.5 and earlier models accept one. The replacement starts by making the final entry a `user` message:

```python
messages=[{"role": "user", "content": "Plan two days in Lisbon."}]
```

What comes next depends on what the prefill was for. For JSON that follows a schema, use structured outputs. For some other format, describe it in the system prompt, the request's `system` field. To skip a preamble, ask there for a direct answer. Earlier `assistant` messages in the history can stay, because one that isn't last is not a prefill.